**Q: My manager says Slack is enabled for our org in Claude and I need to "connect it on my end." Where is that, and how can I tell it worked?**

Go to **Customize > Connectors** in claude.ai, or open claude.ai/customize/connectors directly. **Customize** is the page that holds your connectors, skills, and plugins. Find **Slack** there and select **Connect**.

The button itself confirms the result: when the connection succeeds, **Connect** on the Slack connector changes to **Disconnect**.

This member step comes after an Owner has enabled the Slack connector for the organization. The connector is available on Team and Enterprise plans, and it lets Claude in claude.ai search your workspace's channels, direct messages, and files.